`/add-commerce-flow` handles a single flow per use, and it needs an agent to add that flow to. Part of the Claude Code plugin for Claude for commerce, the open-source blueprint for shopping and merchant agents, the command delivers the flow in three pieces. The flow's skill is copied into the agent, the tools that the skill's flow calls are wired up, and the first eval cases for the flow are written.